**Listing the spoken languages for Zoom live transcription**

Building a list of spoken languages for live transcription means copying items out of an SDK vector. In the Windows Video SDK example of the partner-built Zoom plugin (Anthropic's knowledge-work-plugins repository), a loop reads the size with `GetCount()` and each entry with `GetItem(i)`:

```cpp
if (langList) {
    for (int i = 0; i < langList->GetCount(); i++) {
        languages.push_back(langList->GetItem(i));
    }
}
```

The variable `langList` has type `IVideoSDKVector<ILiveTranscriptionLanguage*>*` and is the return value of the transcription helper's `getAvailableSpokenLanguages()`.